## How to Manage a Federation Rule and Its Workspaces with the Claude API

The Claude API's Organization endpoints manage workload identity federation rules under `/v1/organizations/federation_rules`. These steps follow one rule from creation to archiving.

**1. Get the right token.** Every federation rule endpoint, the workspace ones included, needs an OAuth access token carrying the `org:admin` scope. An Admin API key is not accepted. Obtain the token from a workload identity federation rule or from this command:

```
ant auth login --scope org:admin
```

**2. See what exists, then create the rule.** List Federation Rules and Create Federation Rule share a path and differ by method.

```
GET  /v1/organizations/federation_rules
POST /v1/organizations/federation_rules
```

**3. Read or change the rule.** Put its `federation_rule_id` in the path. `GET` retrieves the rule, and `POST` updates it.

```
GET  /v1/organizations/federation_rules/{federation_rule_id}
POST /v1/organizations/federation_rules/{federation_rule_id}
```

**4. Manage its workspaces.** Add a workspace with `POST` on the rule's `/workspaces` sub-path, and list the rule's workspaces with `GET` on that same sub-path. Removing one uses `DELETE` and takes a second identifier, the `workspace_id`.

```
POST   /v1/organizations/federation_rules/{federation_rule_id}/workspaces
GET    /v1/organizations/federation_rules/{federation_rule_id}/workspaces
DELETE /v1/organizations/federation_rules/{federation_rule_id}/workspaces/{workspace_id}
```

**5. Archive the rule.** Archive Federation Rule is a `POST` to the rule's `/archive` sub-path.

```
POST /v1/organizations/federation_rules/{federation_rule_id}/archive
```

The credential is the same from step 2 through step 5: an `org:admin` OAuth token, never an Admin API key. Anthropic's guide for these endpoints is "Manage WIF with the Admin API", where WIF stands for workload identity federation.